An ID that begins with `tdst_` identifies a telemetry destination, and one that begins with `wrkspc_` identifies a workspace. Removing a workspace from a destination's list in the Claude API takes one of each, placed in the URL path as strings. The `tdst_...` value goes in `destination_id` and the `wrkspc_...` value goes in `workspace_id`, the two path parameters of the beta Remove a Telemetry Destination Workspace endpoint.